**SCIM provisioning from Okta to Claude: availability**

SCIM provisioning is the method in which Okta automatically creates Claude accounts for the people assigned to the Claude app. It is available only on Enterprise plans and eligible Console organizations. Team plans don't have it, so a Team plan admin skips the SCIM step of Okta single sign-on (SSO) setup. Those organizations can use JIT provisioning, which provisions each person on their first SSO login.